A colleague suggests dropping the identity token of a school-timetable assistant into a browser-based decoder to see why the Claude API rejects it. The developer wants the token's contents but hesitates over the method.

Don't paste it there. The token is a JWT-SVID, the short-lived JSON Web Token that Idira Secure Workload Access (SWA) issues and that Workload Identity Federation exchanges for an Anthropic access token. It is a live credential.

To see what SWA issues the workload, decode a JWT-SVID in the place where the workload runs:

- In Kubernetes, use `kubectl exec` in the application container.
- On virtual machines and bare metal, run the decoding command as the workload's user.

If spiffe-helper writes the token to a file, decode that file with `jq`. If the code uses a token provider, a function that fetches the token from the SWA Agent, fetch a token and decode it locally.